**Support case: moving saved Claude Sonnet 5.5 conversations to a contractor's account**

*What the customer reported.* A company exported conversations, including their thinking blocks (the content blocks that hold the model's thinking), from its own account. A contractor replayed them on Claude Sonnet 5.5 (`claude-sonnet-5-5`) from an account with no link to the company's. Every request succeeded, and the contractor asked whether the earlier thinking had carried over.

*Answer.* It had not. With the launch on September 28, 2026, thinking blocks produced by Claude Sonnet 5.5 worked only in the account that produced them or in an account linked to it. When a different account sent one, the API dropped the block before the model saw it and let the request go through. A successful response therefore proved nothing about the blocks. These blocks were also tied to the model and to the conversation. Blocks made by earlier models were outside the account restriction.

*Follow-up question.* The contractor then wanted to turn off up-front thinking, and its code, written for Claude Sonnet 5, used the `"disabled"` thinking type. On Claude Sonnet 5.5 the setting to send instead was:

```json
{"thinking": {"type": "between_tools"}}
```

It applied at `high` effort or below, so support asked the contractor to check the effort level on those requests.

*Advice for other models.* Since October 5, 2026, the Models API had reported `capabilities.thinking.types.disabled` on `GET /v1/models` and `GET /v1/models/{model_id}`. That field told a caller ahead of time whether a given model accepts `thinking: {type: "disabled"}`.